**My plan was to compare an attestation's expiry with today's date to see if it's still valid, but I can't find an expiry in the Compliance API Security posture JSON. What now?**

Drop the date comparison and read `attestation.state`, because the response carries no end date. Both `in_force` and `null` mean that the attestation is in effect, and `null` appears only on manual controls. Any other value means that it is not.

An attestation stops being in effect at 00:00 UTC on its end date, and the `state` for that reason is `review_due`. If you want the date itself, an end date that was saved is the `review_date` of the attestation activity.